After lowering effort on his Claude API invoice-matching agent, a developer tried three invoices by hand, saw quicker replies and shipped. Wrong matches surfaced a week later.

The Claude Cookbook on latency optimization advises starting with an eval and a quality bar, because some of the fastest settings fail on accuracy. In its own test (November 2, 2026), 25 of 32 settings cleared a 95% bar; Sonnet 5.5 at low effort, for example, scored 94.4%.

His steps are these. Build an eval from his own invoice tasks that records latency and correctness. Decide the lowest acceptable quality up front, before looking at results. Test combinations of levers, such as model, effort, fast mode and fewer round trips, and rerun the eval on every change. Ship the fastest combination that clears the bar.